**Q: What does `AnthropicInvalidDataException` mean?**

In the Anthropic C# SDK, it signals data that doesn't fit the SDK's models. Four situations produce it:

- The JSON won't deserialize.
- A `Validate()` call failed.
- A required field is absent.
- A helper met a wire shape, meaning a form of data exchanged with the API, that it can't interpret.

According to the CLAUDE.md guide in `anthropics/anthropic-sdk-csharp`, this is the type that the SDK's hand-written code throws most. It derives from `AnthropicException` in the `Anthropic.Exceptions` namespace, so a `catch` clause for that base type also catches it.